**Q: When Claude for PowerPoint looks up icons for my slides, what gets sent out, and does Microsoft see who I am?**

Claude writes search words to look through Microsoft's icon library. The add-in sends those words to `pivot.claude.ai`, which passes them on to Microsoft's icon service. Because Claude composes the words for your task, they can reflect your conversation or the content of the presentation. The request to Microsoft does not include your account or your email address.

Icon search in Claude for PowerPoint is available only when you sign in with a Claude account and inference goes to `api.anthropic.com`. It is not available when the add-in is deployed through Amazon Bedrock, Google Cloud Vertex AI, Microsoft Foundry, or an LLM gateway.